# How to start contributing to the Anthropic SDK for Java

The Anthropic SDK for Java, kept in the GitHub repository anthropics/anthropic-sdk-java, gives Java applications access to the Claude API. These steps take a new contributor from a fresh checkout to a running example.

**1. Build the project.** The repository uses Gradle as its build tool. One command installs all the required dependencies and builds the project:

```sh
$ ./gradlew build
```

**2. Learn which code is generated.** Most of the SDK is produced by a code generator. A hand-made modification is persisted between generations, but it may result in merge conflicts between the manual patch and later changes from the generator.

**3. Experiment in the examples directory.** The generator never modifies the contents of `anthropic-java-example/`. Every file there can be freely edited, and new files can be added. To run an example:

```sh
$ ./gradlew :anthropic-java-example:run
```

**4. Send documentation feedback through an issue.** The SDK's documentation lives at platform.claude.com/docs/en/api/sdks/java. The repository's CONTRIBUTING.md asks people who want to suggest changes to it to open an issue.

**5. Know the license terms before submitting.** Anyone who contributes to the repository agrees that their contributions are licensed under the Apache License, Version 2.0. The text of that license is in the repository's `LICENSE` file.